# Runbook: a dispatcher that sends some Claude requests in batches

This runbook covers a service that sends each job either directly to the Claude Messages API or through batch processing, where some jobs use async tools.

## Classify the job

A request uses async tools if it has the wait tool, a running result (a `tool_result` with `status: "running"`), or a late result (a further `tool_result` for a call that already has one). One of the three is enough.

## Choose the route

Batch processing has no support for async tools. Send a request outside a batch if it includes the wait tool or if any `tool_result` block carries a `status` field.

## Recognize the failure

| Route | What comes back |
|---|---|
| Direct request with an async tool error | A 400 `invalid_request_error`, returned before Claude is called |
| Request that sends a result on a message thread | The same 400 errors, or a 404 `thread_not_found` |
| Batch request with the wait tool or a `status` field | An `errored` result, not a 400 error |

An alert that watches only for 400 errors misses the batch case, so inspect batch results too.

## Locate the block

Most 400 messages open with the path of the block or field at fault. Log the whole message:

```text
messages.2.content.0: a `tool_result` can set `status: "running"`, or follow an earlier result of the same call, only when the call's tool is a custom tool that the request defines.
```

The path counts from zero, so `messages.2.content.0` is the third message's first block. Find the call that this block answers and check its tool. Running and late results are accepted only for a custom tool defined in the request itself, and the API rejects them for any other tool.